Asked to review a client's business plan, a junior consultant finds dozens of assumptions and cannot tell which are too rosy. The evidence she needs is scattered across documents, websites and databases.

Crunched, an AI Excel analyst built on Claude, gathers data from PDFs, images, web sources, third-party financial data providers and customer-specific databases. According to Anthropic's case study, a consultant reviewing a business model can have Crunched scan all assumptions and assess whether each is optimistic, realistic or pessimistic, with rationales and verifiable links to sources. The same data gathering serves private equity. An associate can upload an information memorandum and build an LBO (leveraged buyout) model with granular drivers and assumptions tailored to the specific case ahead of a first meeting.